An owner who wants to know whether cash will cover payroll, and who has overdue invoices to follow up, can ask Claude for both in one request that also prepares the payroll run. Submitting the run remains the owner's step, and the invoice reminders come back as drafts. In the Small Business plugin this job belongs to `/plan-payroll`, a skill built on `cash-flow-snapshot`, `invoice-chase` and `payroll-prep`.